Tradeoff levers exchange cost for intelligence, and Claude Platform has five that position a single model: model choice, effort, re-running failures at a higher setting, budgets and caps, and an elapsed-time clock. The starting point depends on the model in use. If a newer version of it exists, test the upgrade first. If not, begin with an effort sweep, trying different effort levels on the current model.